The rfq-to-quote chain in Claude for Manufacturing still completes when Autodesk Fusion is not available. Step 7, the design step, offers a hand-entered feature list, prefilled from the drawing as read, with every row cited and marked `origin: hand_entered`, for the estimator to confirm at Gate 3. If there is no such list, step 7 is skipped, and after Gate 3 the hours ladder begins at whatever rung exists, down to first principles, labelled. The internal sheet says "Fusion not connected — no model built".